A security training platform notices that some quiz explanations come from a model other than the one it requested. Its developer wants to know which models handled a given request and why the first one declined.

The platform uses server-side fallback on the Claude API, the beta feature (header `server-side-fallback-2026-07-01`) that retries a refused request on another model. The response itself records the attempts in two places:

- `usage.iterations` lists each model that ran, in order.
- The `fallback` blocks give the category of each refusal.

Reading both shows the sequence of models and the reason for each handoff. One case looks different: a fallback model answers and no `fallback` block appears. There, sticky routing sent the turn straight to the fallback model, so no model declined, and the turn is identified by its `fallback_message` entry.